**A worker agent called my inventory lookup tool. Where does the output go?**

*So approvals are working fine now. But one of the subagents in my Claude Managed Agents session calls a custom tool that my own server executes, and I assumed I'd have to post the output into that subagent's thread somehow.*

You post it to the session, through the same call you use for approvals: `client.beta.sessions.events.send` in the Python SDK. The event type is `user.custom_tool_result`, and it is keyed by `custom_tool_use_id` where an approval is keyed by `tool_use_id`. That id is all the routing the server needs to deliver the result to the subagent that made the call. The `session_thread_id` on the cross-posted request tells you where it came from and is not sent back. These session APIs are in beta.